A developer runs several Claude Code sessions at once, and one of her cloud sessions passes a note to another. Later she tries to reconstruct the sequence and asks an administrator whether the handoff left a trace and what the note said.

The Compliance API feed can confirm the handoff in one specific case:

```
GET /v1/compliance/activities?activity_types[]=ccr_cross_session_message_accepted
```

`ccr_cross_session_message_accepted` is recorded when a message from one of a user's Claude Code cloud sessions is accepted into another session of the same user, and that receiving session requires a trusted device. A cloud session has no device of its own, so the server checks that the sending session requires a trusted device too.

The administrator cannot recover the note from this activity, because the message text is not recorded.